**Atlar connector: permissions and audit trail**

The Atlar connector lets Claude query live data from Atlar, a treasury platform for finance teams. According to the Atlar listing in the Claude marketplace, these queries run "with the same role-based permissions and audit trail as inside Atlar itself." Role-based permissions are access rights tied to a user's role, and an audit trail is a record of activity. By the listing's account, both apply to queries made from Claude just as they do within the platform.